**Our team uses a couple of different Bitsight products. Which ones does the Claude connection support?**

Four are named for the Bitsight MCP server, which connects Claude to an organization's Bitsight data and API. They are Security Posture Management (SPM), Continuous Monitoring (CM), Vendor Risk Management (VRM), and Bitsight Threat Intelligence (CTI). Note that the abbreviation for Bitsight Threat Intelligence is CTI. Bitsight's listing in the Claude marketplace also says the server respects your subscriptions, so support for a product doesn't give you data beyond what you're already entitled to see.